The deployment pipeline for a sports-statistics agent is missing one step: putting the sandbox runner on the cluster. The developer has met the prerequisites and written `cma-values.yaml`, but doesn't know where the chart lives.

Anthropic's `cma-sandboxes` Helm chart, which runs one Claude Managed Agents (beta) sandbox per session, installs from an OCI registry address:

```bash
helm install cma \
  oci://us-docker.pkg.dev/anthropic-public-registry/sandboxes/charts/cma-sandboxes \
  --version 0.1.2 \
  --namespace cma \
  -f cma-values.yaml \
  --wait
```

This creates a release named `cma` in the `cma` namespace at chart version 0.1.2. The step doesn't end there: after the install, run the preflight check described in the chart's install guide, found under `sandboxes/kubernetes` in the `anthropics/anthropic-cli` GitHub repository. The same guide has setup steps for each kind of cluster, upgrades, and key rotation.